Staff at a moving company are tired of clicking "approve" every time the quoting agent looks up a distance or drafts an estimate. The developer is tempted to drop approvals altogether, yet one tool dispatches a truck and crew as soon as it is called.

Claude Managed Agents (beta) sets approval per tool with `permission_policy` (`permissionPolicy` in Java and PHP, `PermissionPolicy` in C# and Go). Anthropic recommends `auto` on most tools. A tool should get `always_ask` instead in either of two cases: you cannot undo its changes outside the sandbox, or relayed end-user text alone should not make it run.

The lookup and drafting tools fit `auto`. Dispatch meets both conditions, since a crew that has driven across town cannot be undone and a customer's typed "send the truck" should not be enough. It gets `always_ask`.